**The Function Health Connector in Claude: An Overview**

Function is a membership service for lab testing. It includes 160+ lab tests per year, which are meant to monitor 1,000+ diseases and to help uncover possible causes of unexplained symptoms. The testing reaches across many body systems and markers: heart, hormones, thyroid, liver, kidneys, toxins, nutrients, inflammation, autoimmunity, immunity and more.

The Function integration brings those results into Claude. It appears in Claude's connector settings under the name "Function Health", and it depends on Claude's ability to use remote connectors. Once it is connected, a Function member can securely view lab test results, ask health questions and get nutrition plans inside a Claude conversation.

Three capabilities make up the core of the connector:

1. **A summary by category.** The member sees an at-a-glance view of lab results, grouped by health category.
2. **A sense of priority.** The member can learn which health areas may need more attention.
3. **Nutrition plans.** The member gets nutrition plans that are informed by their own lab results.

The intended audience is Function members who want to ask their health questions in Claude. Availability has two further limits, one by plan and one by country: the Function Health connector is offered to Claude Pro, Max, and Ultra users, and those users must be in the United States.